A wedding photographer named Tobias had Claude put together a helper for drafting client shot lists, using **Create with Claude** in the Claude desktop app. He never touched a file. Now he wants it listed publicly in Anthropic's directory, and he assumes he must either rewrite everything by hand or hunt for a special channel reserved for things that Claude built.

Neither is needed. His helper is a plugin, which packages skills, commands, and connectors, and its files come from the same conversation in which Claude made it. Tobias reopens that conversation and asks Claude for the plugin as a folder. From there he goes through the normal plugin submission route. The export matters because Anthropic's directory reads plugins from a GitHub repository, and the copy saved on his account can't be submitted as it is.